The stop reason alone cannot tell a streaming Claude tool loop whether execution is safe. `max_tokens` is harmless on a text answer but signals cut-off arguments on a tool call, and `end_turn` after a fallback may hide a refused model's call. TypeScript code using the beta tool runner therefore also inspects the content blocks of the message from `finalMessage()`. A `some` test for blocks of type `tool_use` yields the flag that is combined with `message.stop_reason`:

```typescript
const hasToolUse = message.content.some((b) => b.type === "tool_use");
```